**Walkthrough of an afternoon: from zero cost to a capped paid run**

Priya has saved requests from a Sonnet 5.5 support agent in `captures/`. Sonnet 5.5 uses preserved thinking on the Claude API, so an edit to earlier turns invalidates later `thinking` blocks, and she wants to know whether her harness makes such edits.

Her first attempt is the script name and the folder with no flags. It prints a plan and stops. That is the designed behavior: `drop_block_probe.py` sends nothing to the API until `--yes` is given. She then validates the files, still sending nothing:

```text
python3 shared/preserved-thinking-migration/drop_block_probe.py captures/ --dry-run
```

Next comes the token-counting pass in `error` mode, where a mismatched block produces a 400:

```text
python3 shared/preserved-thinking-migration/drop_block_probe.py captures/ --yes --count-tokens --mode error
```

This run against `/v1/messages/count_tokens` has no charge and samples nothing. It shows her that breaks exist and where they sit. It can't give a number of lost blocks, since the endpoint doesn't return `input_transformations`, the response array that lists dropped blocks.

For that number she needs `/v1/messages`, where each request is billed. She multiplies the request count by input size, looks up current rates, and gets one approval for the full measurement budget. For the first paid run she adds `--max-conversations` to this command as a limit (`--max-requests` is the other cap):

```text
python3 shared/preserved-thinking-migration/drop_block_probe.py captures/ --yes --json probe.json
```

It replays in `drop_block` mode and treats each file as one conversation. A last billed option sets `prefix_mismatch_behavior` to "error" and returns the wording of the 400:

```text
python3 shared/preserved-thinking-migration/drop_block_probe.py captures/ --yes --mode error
```